**I just started with Claude Managed Agents and keep seeing "advisor" mentioned. What does it actually do for my agent?**

In Claude Managed Agents (beta), an advisor is a second model that your agent can ask for strategic guidance in the middle of a turn. The part of the session that does the asking is the primary thread, meaning the main conversation run by the session's agent, as opposed to the threads of any subagents it delegates to. Typical reasons to consult are planning an approach to a task, getting unstuck, and having work reviewed before finishing. The consultation happens mid-turn, so the agent receives the guidance while it is still working and can act on it before the turn ends.